**Must the store be opened to everyone first?**

A Microsoft 365 administrator at an engineering company keeps user access to Microsoft's add-in store switched off. Asked to roll out Claude in Outlook, he drafts a change request to turn that access on, assuming the rollout depends on it.

He can drop the request. Deploying Claude for Outlook, the add-in that brings Claude into Outlook, does not require the setting that lets users access the Office Store, which Microsoft now calls Microsoft Marketplace. Microsoft states that the setting does not apply to Outlook add-ins.

He leaves it as it is and goes to Settings, then Integrated apps, in the Microsoft 365 Admin Center, searches for "Claude for Outlook", and deploys it. For people who install the add-in for themselves, the relevant control is the My Marketplace Apps user role in Exchange Online.